The seo-ai-visibility audit checklist in Anthropic's Small Business plugin tells Claude how to lay out the audit report: five findings go in the body and everything else goes in an appendix. A sample report for a made-up business, Okonkwo Mechanical, shows the format. It opens with a one-line summary, lists five fixes in order with an impact level and a time estimate for each, and ends with a note on what could not be checked, in that case a customer portal behind a login.